The `/pre-meeting` skill in Anthropic's Claude for Financial Advisors plugin builds a prep document for a client review meeting, and it sets a rule about voice. Claude is told to write the document in the advisor's voice or in no voice, and never to appear in it as "I", "me" or "my". The rule covers the whole file, talking points included, and applies even to a document that never reaches the client. The language is to stay client-friendly throughout. Claude's closing chat message is separate from the document, so the rule does not cover it.